GPQA is a benchmark, or standard test for AI models, that measures expert knowledge. A model taking it answers 448 multiple-choice questions in biology, physics and chemistry. PhD-level experts scored 65% on it in their own field. It is one of four science benchmarks described in the Claude Academy course AI Fluency for Scientists (beta).